**Briefing: HIP-4 Tools in the Coinversa Pulse Plugin**

**Subject.** Coinversa Pulse is a plugin in the Claude marketplace that serves live trading data from Hyperliquid. One part of its coverage is HIP-4 prediction and outcome markets, and a family of tools with the prefix `hip4_` appears in its marketplace listing.

**Where HIP-4 sits in the coverage.** Prediction and outcome markets are one item among several. The plugin also reports live positions, liquidations, open interest, funding, order-book depth and full trading history with PnL (profit and loss).

**The tools.** Twelve HIP-4 tools are named in the listing:

- `hip4_cross_product_overlap`
- `hip4_daily_volume`
- `hip4_most_active`
- `hip4_outcome`
- `hip4_outcome_recent_trades`
- `hip4_outcome_summary`
- `hip4_outcomes`
- `hip4_perp_position_context`
- `hip4_questions`
- `hip4_recent_settlements`
- `hip4_top_traders`
- `hip4_trader_outcomes`

Two of the names differ by one letter: `hip4_outcome` and `hip4_outcomes` are listed as separate tools. Two more extend the singular form, namely `hip4_outcome_recent_trades` and `hip4_outcome_summary`.

**Limits.** These twelve belong to a set that the listing puts at over 100 tools, all of them read-only. That condition applies to the HIP-4 family as it does to the rest. According to the listing, Coinversa does not place trades, does not touch funds and does not ask for wallet keys at any point. The same listing describes what the plugin provides as market data and analytics only, and says that it is not investment advice.